**Self-test: Anthropic SDK middleware**

Middleware is a hook in the Anthropic SDK that runs a developer's code around the SDK's HTTP requests. Each question is followed by its answer.

**1. Name four jobs that suit middleware.**
Logging, custom retries, request annotation, and sending declined requests to a fallback model. All four are cross-cutting concerns, meaning that they apply across many calls.

**2. A client has middleware A followed by middleware B. Which of them sees the response first?**
B does. Outbound, the order is SDK, A, B, HTTP client. Inbound, the response goes from the HTTP client to B, then to A, then to the SDK. This round trip occurs on each attempt, and the application receives its result only after the last one.

**3. In that chain, what is the "next handler" for A, and what is it for B?**
A middleware function receives the outgoing request and a next handler among its parameters. For A, the next handler is B. B is last, so its next handler sends the request with the HTTP client.

**4. A Python program runs `timed = client.with_middleware(timing_middleware)`, where `timing_middleware` is a middleware function. Should it close `timed` when finished?**
It should not. `timed` is a copy that shares the HTTP client of `client`.

**5. A team reaches Claude through Microsoft Foundry and through Google managed Claude Models on Google Cloud. Is middleware stable on both?**
Yes. It is also stable on Anthropic managed Claude Models on Google Cloud, the Claude API, Claude Platform on AWS, and Amazon Bedrock, including bedrock-runtime.